**Who restores the interrupted text**

Half a paragraph is left in `incomplete_content` when a Claude API turn pauses, and the client has no job to do with it on the next request. Replaying incomplete blocks is the API's responsibility, so the resumed response delivers the full text block, with earlier and newer output together. The client only has to identify the unfinished block, and the value that does so is the resumption token of Resumable Messages, a beta feature.